A second-year nursing student hears a classmate mention a quiz-making add-on for Claude. She assumes that such a thing is meant for the people who stand at the front of a classroom, and she wonders whether it has any use for someone studying alone.

The listing for the Kahoot! plugin in the Claude marketplace answers this by naming three example users. The first is a teacher designing formative assessments. The second is a manager running zero-prep icebreakers. The third is a student creating personalized flashcards, which matches her situation. The listing gives these three as examples of people whose needs the generated multiple-choice activity is tailored to, so by its own description the Kahoot! plugin covers teaching, workplace meetings and individual study.